Tomás administers his software company's Claude Enterprise account. The head of customer success has asked him to let her team query Claude in Slack about the billing repository, on the condition that Claude can look at the code but not edit it. He wants to know where the switch is.

The setting belongs to Claude Tag, and an admin changes it for the specific GitHub repository. Tomás opens Organization settings > Claude Tag > Claude's access and chooses Read-only for the billing repository. That choice gives Claude Tag read-only access to it. The customer success team can then ask Claude how the code works, while Claude can't push changes or open pull requests unless another grant allows it. Anthropic announced this option on December 7, 2026, for Team and Enterprise plans.